The /draft-response skill in Anthropic's customer-support plugin, which drafts customer-facing replies, follows a workflow of five steps. Claude is told first to understand the context, second to research context, third to generate the draft, fourth to run quality checks, and fifth to offer iterations. The quality checks come before the draft is presented to the user, while the offers of iteration come after it has been presented.